`create-honeycomb-board` is one of the skills in the Honeycomb plugin listed in the Claude plugin marketplace. The skill designs and creates a Honeycomb board, which is a dashboard, with queries and SLOs. Among its trigger phrases are "make a board", "build a dashboard" and "create a Honeycomb board".